A bakery chain has hired Amara to produce its first real marketing site. The brand's details are already stored in SearchAtlas, and she would like to start from them and be walked through the job from beginning to end.

The `/build-website` command in the SearchAtlas Toolkit, a plugin on the Claude marketplace, is meant for this. It generates a brand new marketing website from brand vault data, meaning the brand information kept in SearchAtlas, and it does so via SearchAtlas Website Studio. The process is guided end-to-end: it begins with brand intake and continues through market research, design selection and content generation. Amara starts it by running:

```
/build-website
```

The command fits her case because the site is new and the brand vault supplies its starting data.